Migration to AWS, a plugin listed in the Claude plugin marketplace on claude.com, works interactively, guiding the user through each phase of a move from Google Cloud Platform to Amazon Web Services. It asks clarifying questions on three topics: scope, compliance and budget. Architecture mappings and cost estimates are produced after those questions have been asked.